`initial_events` is an optional array in the CreateSession body of Claude Managed Agents (beta). It seeds the session with events at creation and starts the agent loop in the same call, with a maximum of 50 events. A `user.message` event carries a `content` array, here with one text block:

```json
{
  "initial_events": [
    {
      "type": "user.message",
      "content": [{ "type": "text", "text": "Review the auth module." }]
    }
  ]
}
```